**Q: We send requests to Claude Fable 5.2 with `speed: "fast"` and retry on Claude Opus 4.8. Can the retry reuse the same body?**

Drop `speed` from the retry first. Fast mode isn't available on Claude Opus 4.8, and a request to that model with `speed: "fast"` returns an error. Any request still going to Opus 4.8 has to leave the parameter out.

Claude Fable 5.2 does support fast mode in Messages API requests. It's opt-in, so requests that don't set `speed: "fast"` need no change when you migrate. Requests that do set it can run in fast mode and be charged at fast mode prices. If you don't want fast mode on Fable 5.2, remove `speed` there too.